**Q: New to this. I figured the Qonto plugin for Claude has nothing for teams or members, just money stuff. Correct?**

No, the plugin covers teams and memberships too. The Qonto plugin in the Claude marketplace offers Qonto MCP, which brings a Qonto business account into Claude. Its tools for teams and memberships include `create_team`, `create_membership`, and `get_authenticated_membership`. The plugin also offers a tool named `get_attachment`. These sit in the same tool list as the ones for clients, quotes, invoices, credit notes, cards, and requests. According to the listing, each action Claude takes through Qonto MCP runs with the same access you already have in the Qonto app.